Manual credential provisioning, paired with Docker Compose, is the shortest path for testing MCP tunnels locally. MCP tunnels are a Claude Platform research preview feature that connects Claude to a private MCP server. Going manual means that **Set up programmatic access** stays switched off while the tunnel is being created in the Claude Console. The quickstart built on this approach is aimed at local testing; production deployments follow either the Deploy with Helm guide or the Deploy with Docker Compose guide.